**Custom tool search and running results**

*My own tool-search tool returns `tool_reference` blocks. It's a custom tool, so can I answer "running" first and deliver the references later?*

No. Being a custom tool is required for an async call on the Messages API, but this case is an exception: a call whose result has `tool_reference` blocks, as in custom tool search, can't be async. Don't send a running result (a `tool_result` with `status: "running"`) for it. Let the tool finish, then answer the call with one final result, meaning a `tool_result` without the running status, which ends the call. That result should have only the `tool_reference` blocks.